A wedding photographer has bookings in three different countries over the summer and needs mobile data on her phone at each venue. She already uses Claude and wonders whether anything in the Claude marketplace sells travel data.

Saily is the plugin that matches her need. According to its listing in the Claude marketplace, Saily is an eSIM store offering mobile data plans for travel across 190+ countries. The listing's tagline is "Browse and buy eSIM data plans for 190+ countries".

To use it, she opens the Saily page at claude.com/marketplace/plugins/saily and selects "Add to Claude". The Saily MCP server, through which AI agents work with the store, lets an agent browse plans by country, so she can check what Saily offers for each of her three destinations.